**Persistent 404 message reads on Claude Platform on AWS and Claude Models on Google Cloud (Anthropic managed)**

On these platforms, a 404 that lasts on a Safety Cases API message read (a request to read a flagged message) may have causes that include:

- The message expired or is no longer flagged.
- None of your Safety Cases lists it.
- You sent it with a user profile.
- You sent it before the workspace started using its safety data bucket.
- You sent it before message reads became available on your platform.
- It has no stored copy, in which case a read can return either 404 or no content.